A developer running a gardening-advice agent notices that conversations from old test runs are still there long after the runs ended. He had assumed they would vanish, and he wants to record how the agent's data is handled.

In Claude Managed Agents (beta), sessions are stateful resources, and their transcripts persist until you delete them. Clearing the test transcripts therefore takes a deletion on his part.

Managed Agents is not eligible for zero data retention (ZDR), with one exception: self-hosted Managed Agents under Legacy ZDR. It is also not eligible for HIPAA, and that status extends to every Managed Agents sub-feature. These data-handling terms apply to three endpoints: `/v1/agents`, `/v1/sessions` and `/v1/environments`.